A tool parameter declared with type `number` cannot be mirrored into an MCP request header, whereas a string, a boolean or an integer can, provided an integer's value stays between −2^53+1 and 2^53−1, JavaScript's safe range. Those three primitive types are the only ones allowed to carry the `x-mcp-header` annotation in a tool's `inputSchema`. The limits come from SEP-2243, a Final Model Context Protocol proposal on Streamable HTTP headers created on 2026-02-04, and any protocol change after its finalization appears in the current specification and changelog.